# Claude for Nonprofits: Team and Enterprise Plans Compared

Anthropic sells Claude for Nonprofits in two plans. Team serves organizations purchasing 2 to 150 seats, while Enterprise is meant for organizations operating at scale and contains everything in Team along with further features.

| Feature | Team | Enterprise |
|---|---|---|
| Claude and Claude Code (the coding tool) | Yes | Yes |
| Claude for Nonprofits skills, pre-installed | Yes | Yes |
| Nonprofit plugins | Yes | Yes |
| Single sign-on (SSO) and domain capture | Yes | Yes |
| File creation (docs, slides, spreadsheets, PDFs) | Yes | Yes |
| Central billing and administration | Yes | Yes |
| Nonprofit guides and docs | Yes | Yes |
| More usage (usage limits apply) | | Added |
| Enhanced context window | | Added |
| Compliance API for observability and monitoring | | Added |
| System for Cross-domain Identity Management (SCIM) | | Added |
| Custom data retention controls | | Added |

**Where verification differs.** A Team customer confirms its nonprofit status through Goodstack, Anthropic's verification partner, in roughly 2–3 minutes. After approval, an email arrives for finishing setup, and the discount is already applied. An Enterprise customer is instead verified directly by Anthropic's nonprofit sales team in the course of the sales process.

**What the plans share on security.** According to Anthropic, Claude for Nonprofits plans come with enterprise-grade security and with advanced permissions that help protect who can access data. The plans are configurable to meet SOC 2 Type II, ISO 27001, ISO 42001 and CSA Star compliance needs, and trust.anthropic.com has the details.